**Q: On Windows, I used to open `claude agents` in a tab where I'd just run some other program, and it ignored my keyboard completely. Was that my terminal or Claude Code?**

It fits a case that Claude Code v2.1.248 fixed. An earlier program can leave a Windows terminal tab in win32-input-mode, and before v2.1.248 Claude Code didn't decode the key records that such a tab sends. Agent view, the research-preview screen for background sessions that `claude agents` opens, therefore didn't react to key presses there.

With v2.1.248, `claude agents` responded to the keyboard when launched in a tab left in that mode. The change was specific to Windows.